Deciding which addresses Claude's browser may open, or holding an action until it is approved, happens before the call reaches the code that operates the browser or desktop (the driver). In the Python and TypeScript SDKs, Anthropic's beta browser and computer toolsets evaluate whatever checks the developer has set and forward only the passing calls. The first need is met by a URL policy for `navigate`, and the second by an approval callback.